**Why an MCP message looks the same on every transport**

A Model Context Protocol (MCP) client uses one message format, JSON-RPC 2.0, whether it talks to its server over stdio or over Streamable HTTP. This is possible because connection setup, message framing, authentication and secure communication are handled separately from the protocol that defines the messages. The part of MCP that takes on those channel-level duties, and abstracts them away from the protocol layer, is called the transport layer.